**Which field says what app a local session came from?**

*Building a per-product breakdown from Compliance API local sessions. What do I group by, and what values should I expect?*

Group by `product_surface`, a string or `null` on each local session (Claude Enterprise only). It is `null` when the product was not recorded. The defined values are:

| Value | Product |
| --- | --- |
| `cowork` | Cowork in Claude Desktop on the user's machine |
| `claude_code` | Claude Code |
| `claude_science` | Claude Science |
| `claude_in_chrome` | The Claude in Chrome extension's built-in chat |
| `office_agents/excel`, `office_agents/powerpoint`, `office_agents/word`, `office_agents/outlook` | Claude for Microsoft 365 in that app |
| `office_agents/google_docs`, `office_agents/google_sheets`, `office_agents/google_slides` | The Claude add-in for that Google app |
| `office_agents` | Claude for Microsoft 365 or a Google add-in, app not recorded |

Let unfamiliar values pass through, since new products can add more.